An e-book store's thumbnail folder keeps growing after its cover-processing agent was halted. Earlier, the agent had launched a file watcher that detached from its shell and regenerates images whenever something changes.

That watcher is a background process, and pausing an agent on a self-hosted Claude Managed Agents server doesn't end it directly. Background processes run until the session's container or pod ends. Where a worker runs outside a container or pod, they can keep going even after the worker itself has ended.

The remedy is to stop the sandbox, the environment in which the session's commands run. The agent's `paused` status covers only what the server has recorded about the agent's own sessions, so the developer checks which containers or pods are still up. If the worker ran outside one, the developer confirms that the watcher is gone as well.